A slide for a sports live-commentary product on the Claude API promises "11% fewer output tokens, benchmark-proven". The developer picked up the number while arguing for prompt work that would shorten streamed replies.

The number exists, but the label is wrong. One customer self-reported output-token cuts of about 11% with quality flat or up. That is a practitioner report from a single customer and not a benchmark measurement.

The underlying argument still holds: streamed tokens are directly perceived latency, so output-token prompting rises in priority for latency-bound products such as live commentary. A corrected slide would cite the roughly 11% as one customer's self-report and treat it as a reason to run a trial. The figure to promise is the one the team measures on its own eval, comparing output tokens and quality before and after the prompt change.